Where a comps spreadsheet is built decides which API Claude writes formulas with. A standalone .xlsx file is generated in Python with openpyxl, using formula strings like `cell.value = "=E7/C7"`. Work inside Excel through an Office Add-in uses Office JS instead: code runs in `Excel.run(async (context) => {...})`, formulas go in via `range.formulas = [["=E7/C7"]]` and not `range.values`, styling uses `range.format.*`, and Excel recalculates natively without an extra step. The comps-analysis skill in anthropics/financial-services, published by Anthropic, sets out this split for comparable company analyses.